A patent-search tool shows a spinner for an hour. The session status reads `running`, no events arrive, and the developer can't tell whether the agent declined the task.

With async tools on Claude Managed Agents, a refusal or an error can stop the agent while its scripts stay open. Only an idle reports a refusal, through `stop_details.type`. Inspect every idle, including one whose stop reason is `requires_action`, and read `session.error` events as well (Python):

```python
if event.type == "session.status_idle":
    if event.stop_details and event.stop_details.type == "refusal":
        print("The agent refused")
elif event.type == "session.error":
    print(event.error.message)
```

That idle might never come, so event handling alone isn't enough. Add a quiet-time check in the tool's own code: a `running` session that has gone silent can need a `user.message`, or a `user.interrupt`, which ends the open scripts.